# How to complete one part of "Ship Your First Managed Agent"

In the "Ship Your First Managed Agent" workshop (anthropics/cwc-workshops), which teaches Claude Managed Agents, `agent.py` holds stub functions grouped into four parts. The workshop's CLAUDE.md gives Claude Code four steps for each part.

1. **Read the stub comments.** They supply the exact call shapes and the values that cannot be looked up: model constants, mount paths and the beta header. They are used as written. The workshop was tested with `anthropic==0.116.0`, and if a stub's call shape disagrees with a newer SDK, Claude Code is to say so instead of guessing.
2. **Implement only that part.** This covers the part's own functions and the small additions that the comments name in earlier functions, such as the roster in `setup_agent()`, the memory resources in `start_session()` and the second skill.
3. **Run the check without being asked.** The command below drives the live API and prints PASS or FAIL per part. Claude Code fixes what fails and reruns it until it passes.

```
python check.py --part N
```

4. **Explain in three short bullets.** They cover what changed, which Managed Agents concept it uses and where to see it in the dashboard.

Edits are confined to `agent.py`, plus the optional prompt, memory-seed and skill files when the participant asks. The files `provided.py`, `state.py`, `check.py` and `cleanup.py` are fixed. The `solutions/` folder is the answer key and must stay unopened, so the work comes from the stub comments and the installed `anthropic` package.

To see the result, start the dashboard, whose chat panel shows which parts are on:

```
streamlit run app.py
```

Inside the agent's container, the log is mounted at `/mnt/session/uploads/app.log`.